Reconciling a month of pharmacy stock counts means hundreds of clicks in an inventory program, and the developer automating it wants to know how fast the conversation will grow. Her agent uses Claude's computer use tool (`computer_toolset_20260801`), which lets Claude take screenshots and control a mouse and keyboard while her application runs every call.

Screenshots are the part she can estimate. Each one adds roughly 1,000–1,800 input tokens, so 60 captures kept in the history amount to about 60,000–108,000 tokens. Tokens aren't the only ceiling: the Claude API also limits how many images a request may contain and how large the request may be.

Her agent loop should therefore shorten its history before reaching those two limits. On models with preserved thinking, the method is on-demand compaction, which is in beta. On other models, she prunes, meaning she removes older screenshots.